To read one particular version of a Plugin, or whichever version of that Plugin is newest, a Claude Enterprise organization sends a `GET` request to `/v1/organizations/plugins/{plugin_id}/versions/{version}` on the Claude API. What comes back is a `PluginVersion` object for that one version. This operation belongs to the Plugins API and is named Get Plugin Version. Organizations that have HIPAA readiness enabled cannot use it.